**I just got my first response back from Claude with the quickstart. What should I learn now?**

Learn the Messages API patterns next. The Messages API is the interface your quickstart program already used: you sent a model name, a token limit and a list of messages, and Claude returned a message with its answer. Every Claude integration relies on these patterns, whether you call the Claude API with cURL, the `ant` CLI or an Anthropic SDK, so they are the recommended topic right after a first successful call. The guide titled "Using the Messages API" covers them. Once those basics feel comfortable, you can branch out to comparing models, browsing features, reading SDK reference material and reviewing authentication options.